**Q: I'm new to Anthropic's small-business plugin and never told it where my company is or what money we use. How would the tax-season-organizer skill find that out from Xero?**

It asks Xero. When the business context has no Country or Currency, the skill tells Claude to read `get_organisation_info` first, ahead of the profit and loss call in quarterly mode. That one tool returns both the country and the currency, and it also gives the base currency that the P&L (profit and loss report) is in. The read is conditional: the skill's guide calls for it when Country or Currency is missing. The skill covers US federal tax, and its guide says to confirm this Xero tool name before the first live run.